**How to seed a memory store before an agent's first session (Claude Managed Agents, Python)**

A memory store in Claude Managed Agents is a persistent set of files that an agent sees under `/mnt/memory/` and that your application can read and write through the API. If you already hold facts about a customer, from an account profile or a purchase history, write them into the store so the agent starts informed.

Memory stores are in public beta and the API may change. You need an API key with access to the Claude Managed Agents beta, Python 3.11 or later, and a recent Anthropic Python SDK (`anthropic>=0.91.0`). The SDK adds the `anthropic-beta` header for every method under `client.beta`.

1. Create the store with `client.beta.memory_stores.create`, passing a `name` and a `description`.
2. Write a file with `client.beta.memory_stores.memories.create`. The store ID comes first, followed by `path` and `content`.
3. Print `.path` on the returned object to confirm which file was written.
4. Create the customer's first session only after that, with the store attached.

```python
from anthropic import Anthropic

client = Anthropic()

store = client.beta.memory_stores.create(
    name="Shopper Preferences",
    description="One customer's shopping preferences.",
)

seeded = client.beta.memory_stores.memories.create(
    store.id,
    path="/purchase-history.md",
    content=(
        "## Recent purchases\n"
        "- Canvas tote, olive, $89 (Jan 2026)\n"
        "- Wool beanie, rust, $34 (Dec 2025)\n"
    ),
)
print(f"Seeded {seeded.path}")  # Seeded /purchase-history.md
```

Two ordering rules apply. In a real application, seeding happens before any sessions are created. In a script or notebook that also cleans up, the write has to run before `client.beta.memory_stores.delete(store.id)`, since that call removes the store.